# Privacy Legal: An Overview of the Plugin

Privacy Legal is a plugin listed on the Claude marketplace at claude.com/marketplace/plugins/privacy-legal. Its listing describes five kinds of work. The plugin triages processing activities and generates Privacy Impact Assessments (PIAs). It reviews Data Processing Agreements (DPAs) from either the controller's or the processor's side, and it drafts responses to Data Subject Access Requests (DSARs) within statutory timelines. It also monitors policy drift against practice.

Six components are named as included:

- cold-start-interview
- customize
- dpa-review
- dsar-response
- matter-workspace
- pia-generation

Two of the six concern context: what the plugin knows about the user's practice, and how that knowledge is kept apart from one client to the next.

The first is cold-start-interview. It learns the user's privacy practice and writes a file named CLAUDE.md from three documents that belong to the user: a policy, a DPA template and a reference PIA. The interview is intended for the first run, and it also applies when CLAUDE.md is missing or has placeholders.

The second is matter-workspace, which serves practitioners who work for more than one client. It keeps the context of one client or engagement separate from every other. A user can create a matter workspace, list workspaces, switch between them, close one, or detach, which means working at practice level.